Comparing camera prices across dozens of shops, a shopping-research agent accumulates page after page of fetched results in a single conversation. It already saves its findings to files, but the conversation itself keeps growing toward the limit, and the developer needs a way to shrink it.

Those saved files come from the Claude memory tool, which stores information under `/memories` outside the context window. Claude Platform offers two features that pair with it for long-running conversations, and they work differently.

Context editing clears specific tool results, and it does so on the client. It suits this agent if old fetched pages are the bulk of the problem.

Compaction acts on the server. When the conversation approaches the context window limit, it automatically summarizes the whole conversation rather than removing particular results.

Either can run alongside the memory tool.